Speeds up to 2.5x faster are available on Claude Opus 5.5 and Claude Fable 5.2 for customers willing to pay twice the usual rate, according to Anthropic. The company's pricing page puts the cost at 2x standard pricing and names those two models as the ones the offer covers. The option is called fast mode.